How does a client prove its identity to Claude Platform on AWS, the Anthropic-operated Claude service reached through an AWS account? It either signs each request with SigV4 or presents an API key. Those two choices are the whole list for now. A developer planning an integration who expects a third route will not find one, because OAuth authentication appears among the capabilities that are not currently available on this platform.